**Q: I want a Claude Code hook that actually looks at my files before deciding anything. Can a hook do that, or does it just ask a model once?**

It can, with an agent-based hook, set as `type: "agent"`. A prompt hook (`type: "prompt"`) makes a single LLM call and decides from what it was sent. An agent hook instead spawns a subagent, which can read files, search code and use other tools to verify a condition before returning its decision.

Agent hooks are experimental, so their behavior and configuration may change in future releases. For production workflows, prefer command hooks (`type: "command"`), which run a shell command that you define.